**Q: If an RFQ leaves a key field blank and the worst case is something we can't build, I take it Claude for Manufacturing halts the intake as a disqualifier?**

It does not halt. The `customer-inquiry-intake` skill checks manufacturability first, and a hard disqualifier stops the sequence at that point, before anything is asked of the customer. But the skill holds that a hard disqualifier which is only arguable from a missing field is not a disqualifier at all. It is a scoring input to the bid/no-bid recommendation.

The instruction to Claude is direct: "Never stop the sequence on a blank." Something the RFQ (request for quote) never stated is reported on the skill's missing register, the list of unstated fields, and intake continues.